**Effort levels in Claude Code**

Effort levels are one of two ways to control how much Claude reasons in Claude Code before it responds. The other way is the extended thinking settings. An effort level governs adaptive reasoning, the mechanism that lets the model decide on each step whether to think at all and how much, judged by how complex the task is. Support for effort depends on the model, and some models available in Claude Code do not support it.